A clean technical screen does not guarantee that an invention disclosure moves forward. When the invention sits in a field where the company does not file patents, the outcome is often a decline anyway. That guidance comes from the invention-intake skill of Anthropic's ip-legal plugin, in the claude-for-legal repository, which learns the company's technology areas of interest (the areas where it files and those where it does not) from the practice profile that Claude loads first.